**Q: My parser looks for `</relevant_indices>` in the reranker's reply and never finds it. Is Claude forgetting to close the tag?**

The missing tag is expected. The reranking call to `claude-haiku-5-5` in the Claude Cookbook guide "Retrieval augmented generation" (July 2, 2024) sets `stop_sequences=["</relevant_indices>"]`, and the stop sequence trims the closing tag. The reply looks like `<relevant_indices>1, 4, 7`. The guide's Python code keeps what follows the opening tag, splits it on commas and converts each item to `int`:

```python
response_text = get_text(response).strip()
indices_str = response_text.split("<relevant_indices>")[-1].strip()
relevant_indices = []
for idx in indices_str.split(","):
    try:
        relevant_indices.append(int(idx.strip()))
    except ValueError:
        continue  # Skip invalid indices
```

`get_text` is the helper that the guide uses to get the reply text from the response.